Dmitri is adding an export button to a library catalog system and has not decided what should happen on errors or whether older file formats must keep working. Phase 3, Clarifying Questions, of the `/feature-dev` command in the Feature Development Plugin (anthropics/claude-plugins-official) exists to fill such gaps before design begins. The command marks it plainly: "This is one of the most important phases. DO NOT SKIP."

Claude is told to review the codebase findings and the original request, then identify underspecified aspects: edge cases, error handling, integration points, scope boundaries, design preferences, backward compatibility and performance needs. It presents all questions to the user in a clear, organized list and waits for answers before proceeding to architecture design. Dmitri's two open points fall under error handling and backward compatibility.